**Decision guide: should this company be a funding-digest seed?**

A seed is a starting company that the funding-digest skill of the partner-built S&P Global plugin (repository anthropics/financial-services) uses when a user names only a sector. The skill's reference file, `sector-seeds.md`, supports these decisions.

**Did `get_info_from_identifiers` return nothing?** Retry with the S&P Global legal name. If that fails too, the company may not be indexed yet, and the last resort is to pass the `company_id` itself as the identifier.

**Did the name resolve to a different company?** Leave it out. "Lemon8" resolves to the small Dutch firm Lemon8 B.V., not ByteDance's social media app, and ByteDance's apps are subsidiaries lacking independent funding rounds.

**Is the status "Operating Subsidiary"?** Skip it for funding queries, since acquired companies and subsidiaries resolve but return zero funding rounds. The reference excludes Shockwave Medical, which Johnson & Johnson acquired in May 2024, and BeReal, which Voodoo acquired in June 2024.

**Has the company closed?** Exclude it. Convoy shut down in October 2023; the identifier resolves and historical rounds remain available, but new activity will not appear.

**Is its funding captured through equity markets?** Temu is excluded because its parent, PDD Holdings, is a massive public conglomerate whose funding activity is captured via equity markets and not venture rounds.

**Is it Cerebral?** The reference says this digital health company is still operating but has faced significant regulatory issues. Include it only when the user specifically requests it.